# How to turn on message threads in a Claude Messages API client

A message thread stores a conversation on the server briefly, so that later requests carry only new messages. The feature is in beta. Enabling it takes a header and a parameter on `/v1/messages`.

**1. Send the beta header.** Requests that use a thread need `message-threads-2026-08-12`. Beta headers are how the Claude API grants access to experimental features and new model capabilities ahead of their inclusion in the standard API.

**2. Create the thread.** Send the first `/v1/messages` request with the full conversation, `system`, and `tools`, and add this field to the body:

```json
"thread": {"type": "create"}
```

The API stores the conversation, Claude's reply included, under the response `id`.

**3. Continue it.** Call `/v1/messages` again with the messages written since the previous response. Omit `system` and `tools`, because the thread keeps the values from the create request. Add:

```json
"thread": {"type": "continue", "previous_message_id": "<previous id>"}
```

Each new response `id` is the one to use on the following turn.

**4. Keep your own copy of the conversation.** The server holds the conversation, system prompt, and tools in memory only, encrypted under a server-managed key, and never writes them to durable storage. It deletes them no more than 1 hour after the thread was last used. No API lists or reads a thread.

**5. Handle replay.** A 404 error with the code `thread_not_found` means the API cannot continue the thread. Send the full conversation, including the new messages, in a fresh create request.